"Tool failed" is the entire message that a board-game rules assistant returns whenever Claude's streamed arguments cannot be decoded. The message does not say what went wrong, and the broken text is gone by the time the developer investigates.

On the Claude API, the `content` of a `tool_result` block does not have to be JSON, so plain text is allowed. A wrapper does more, though. Fine-grained tool streaming (`eager_input_streaming: true`) sends unvalidated input, and when that input will not parse, it can go inside a JSON object under a single key:

```json
{
  "INVALID_JSON": "<the unparseable input you received>"
}
```

This makes it unambiguous to Claude that the app received invalid JSON, and it preserves the original input for debugging. The wrapper is serialized to a string and sent with `is_error` set to `true`. A strict tool call whose block stays open is instead omitted from the next request.